The Anthropic Helm chart for MCP tunnels (a research preview feature of Claude Platform) installs the tunnel stack on a Kubernetes cluster. The stack arrives as a single Deployment, which the chart attaches to your tunnel. That tunnel has two possible origins: the chart's setup hook can create it for you, or you can point the chart at an existing tunnel made earlier in the Claude Console.